**Connecting back to the same laptop doesn't work**

After a company policy change, Elif, a QA engineer, still sees yesterday's session listed in the Claude desktop app but can't continue it. She tries a trick, adding an SSH connection to her own laptop, and the app refuses that too.

Both results come from the managed setting `disableDesktopLocalSessions: true`, which Claude Desktop v1.37937.0 or later reads. With it, the app refuses to start or resume a Code session on the device, and that includes an SSH connection back to the same machine. Existing local sessions stay listed but can't continue.

Two kinds of session are unaffected: SSH sessions to other hosts and cloud sessions. Elif should start her work in one of those. The key applies to the desktop app only, and the Claude Code terminal CLI ignores it.